List Slack Channels, in the beta Claude Tag API for Claude Enterprise organizations, accepts more than a workspace's Slack ID in its required `slack_workspace_id` parameter (`slackWorkspaceId` in Java, `slackWorkspaceID` in PHP, `SlackWorkspaceID` in C# and Go). Pass an Enterprise Grid's Slack org ID, which begins with `E`, and it returns the channels stored under that Grid. A channel shared with a whole Grid, Slack's company-wide group of workspaces, can be stored this way rather than under a single workspace's ID.